HTTP 429 and 529 errors can come back from the Claude API before Claude runs when a request uses structured outputs. The API can return either status while it compiles the JSON output schema supplied with the request. The way to recover from these errors is to wait and retry the request later.